**What gets stripped from EFS Transcripts on Claude Platform?** Short list, please. Also: can I rely on it to protect our setup from a customer who holds the bucket?

On Claude Platform, Enterprise Frontier Safeguards (EFS) Transcripts, the readable copies of prompts and responses, leave out four things:

- your system prompt
- tool definitions
- MCP server definitions
- output schemas

Don't treat the omission as full protection. A customer who holds the bucket and sends requests might still infer text that you add to those requests, such as the system prompt and tool definitions, even with no Safety Case. Tool calls and their results do appear in Transcripts. Keep secrets out of the text you add, and hold the bucket yourself if your prompts must stay private from the customer.